Last quarter's staffing plan for Diego's content studio looked tidy in the spreadsheet and fell apart by week three. He wants to know what he probably got wrong before drafting the next one.

The capacity-plan skill in Anthropic's Operations plugin names four common pitfalls that make a useful checklist. One is planning to 100% utilization, which assigns every hour and leaves no buffer for surprises. Another is ignoring meeting load and the cost of context-switching between tasks. A third is failing to account for vacation, holidays and sick time. The last is treating all hours as equal, when creative work differs from admin work. Diego can compare his old spreadsheet against these four and then run `/capacity-plan` with his studio as the scope.